**`skill_id` in List Skill Versions**

`skill_id` is the only path parameter of List Skill Versions, a beta endpoint of the Claude API. It is a string holding the skill's unique identifier, and it fills the placeholder in `GET /v1/skills/{skill_id}/versions` to select whose versions are returned. One caution applies: the format and length of skill IDs may change over time, so client code should not depend on their present shape.